**Getting a first reply from a new Zoom Team Chat bot**

To see a newly built Zoom Team Chat bot answer, a developer sends its slash command with the word `help` in any Team Chat channel; the sample bot should respond to `/mybot help` with its help message. The bot has to be installed first, which takes two clicks, Add App Now followed by Allow. The chatbot setup example in the Zoom plugin, a partner-built plugin in Anthropic's knowledge-work-plugins repository, performs that installation on the Local Test page of Zoom Marketplace.